**Connector tools in Claude**

A tool, in the context of a Claude connector, is an action that Claude can take in the outside app or service the connector links to. Searching your calendar is one example: a calendar connector gives Claude a tool for that job. Tools come with a cost in space. As you turn on more connectors, their tools can take up more room in the chat.